**We pinned `anthropic-java` a good while ago. A teammate's `for (var event : stream)` over Managed Agents events works in her project, so it should work in ours too, right?**

Only if your pinned version is recent enough. Looping over the stream object itself with a for-each statement needs Anthropic Java SDK 3.3.0 or later. This is the pattern in question:

```java
try (var stream = client.beta().sessions().events().streamStreaming(session.id())) {
    for (var event : stream) {
        // handle each Managed Agents session event
    }
}
```

Look at the version in your build file, and raise it if it is below 3.3.0. Version 3.24.0, for example, meets the requirement:

```xml
<dependency>
    <groupId>com.anthropic</groupId>
    <artifactId>anthropic-java</artifactId>
    <version>3.24.0</version>
</dependency>
```